**Searched IAM for managed policies starting with "Claude" and with "aws-external-anthropic". Nothing useful. What are the Claude Platform on AWS ones actually called?**

You were searching the wrong prefix. `aws-external-anthropic` is the SigV4 service name and the namespace for individual IAM actions, as in `aws-external-anthropic:CreateInference`. The AWS managed policies for Claude Platform on AWS follow a different pattern: every name starts with `Anthropic` and finishes with `Access`.

There are five, spelled exactly like this:

- `AnthropicFullAccess`
- `AnthropicInferenceAccess`
- `AnthropicLimitedAccess`
- `AnthropicReadOnlyAccess`
- `AnthropicSelfHostedEnvironmentAccess`

AWS provides them for common access patterns, so attaching one can replace writing a policy of your own.